Between learning the codebase and designing the architecture is where Claude is meant to put its questions to the developer, and implementation is to be held back until the answers arrive. The questions should be specific and concrete, covering ambiguities, edge cases and behaviors the request leaves underspecified, so that assumptions do not fill those gaps. This rule on clarifying questions is one of the core principles of the `/feature-dev` command in the Feature Development Plugin, found in the anthropics/claude-plugins-official repository on GitHub.